Integration engineer Carlos received a public link to a page that a partner company built with Claude Code. In `bypassPermissions` mode he asked Claude to read it, and the read failed, even though the page opens fine in his browser.

The page is another organization's public artifact, a web page Claude Code published to claude.ai (artifacts are available on Pro, Max, Ultra, Team, and Enterprise plans). Claude Code's Artifact tool asks the user before reading one of these, and it does so even in auto mode. Where Claude Code can't ask, as in `bypassPermissions` mode, the tool can't read an outside artifact that Carlos hasn't approved in this conversation.

Carlos needs a permission mode where Claude Code can prompt him, and then he approves the read. Feature-flag fetching must also be on, since the tool can read these artifacts only while it is.